`--resume` and `--continue`, two Claude Code flags, began resurrecting unexpired scheduled tasks in version 2.1.110. In that version the Bash tool also started enforcing the documented maximum timeout instead of accepting arbitrarily large values. A third change affected SDK and headless sessions, which began reading `TRACEPARENT` and `TRACESTATE` from the environment for distributed trace linking.